**Allowed websites in a Claude Tag custom connector**

**Allowed websites** is the field of the Claude Tag custom connector form that takes the API's host, for example `api.example.com`. The connector's credential is sent only to the hosts listed in it. A wildcard is allowed as the leftmost label of a host. Entering `*` alone isn't possible in this field, because a credential is always limited to specific hosts.